Five things can be set up at the moment a Claude Code session begins: background context for Claude, an opening user message, a session title, a list of watched files, and freshly installed skills. The hook event that handles all of them is SessionStart. In that order, the matching output fields are `additionalContext`, `initialUserMessage`, `sessionTitle`, `watchPaths`, and `reloadSkills`. Each one goes in `hookSpecificOutput`, next to `"hookEventName": "SessionStart"`. The general JSON output fields shared by all Claude Code hooks remain available alongside them.

```json
{"hookSpecificOutput": {"hookEventName": "SessionStart", "sessionTitle": "auth-refactor"}}
```